Lucía freelances for an events agency and has built a formatted card that shows session details in Zoom chat. The card will not display, and its definition has many parts, so she cannot tell which one is at fault.

The partner-built Zoom plugin in Anthropic's knowledge-work-plugins GitHub repository addresses this in its team-chat troubleshooting guide, under "Card Not Rendering". It recommends two steps.

First, validate the card JSON payload, meaning the JSON data that describes the card, against known-good examples. Lucía compares her payload with one that is already known to render and looks for differences.

Second, simplify to a minimal card and add components incrementally. She strips the Zoom Team Chat card down to its smallest form and then restores its parts a little at a time, so she can see at which addition the card stops rendering.